Crossword clues for next year's puzzles are being drafted months ahead, yet the puzzle app's Python script pays full price by calling Claude once per answer word and waiting for every reply. The founder wants the bill lower without shortening the prompts.

Work with no one waiting on it fits the Message Batches API, at `POST /v1/messages/batches`. It accepts Messages API requests and charges 50% of standard prices, and the reduction applies to all token usage.

The discount comes with asynchronous processing, so replies do not arrive in the submitting call. The script becomes three steps. It submits the clue requests with `client.messages.batches.create`, polls with `client.messages.batches.retrieve` until `processing_status` is `"ended"`, and then reads the output through `client.messages.batches.results`. Most batches finish within 1 hour and the maximum is 24 hours, which costs nothing on a schedule measured in months.